**Glossary: environment variables affected by Claude Code 2.1.359**

The entries below describe what the Claude Code 2.1.359 release notes of January 5, 2027 reported for each variable.

**`CLAUDE_CODE_MODEL_CAPABILITIES`**: The value `-effort` is the remedy when requests fail behind a proxy because effort is on. The release turned effort on by default on Bedrock, Vertex AI and the Claude apps gateway, including for model names Claude Code doesn't recognize, such as inference profile ARNs and newer models.

**`CLAUDE_CODE_SUBPROCESS_ENV_SCRUB`**: Set to `1`, it began making Claude Code disregard sandbox settings such as `httpProxyPort` and `allowUnixSockets` in project and local settings. Three places remain valid for them: user settings, `--settings` and managed settings.

**`DISABLE_TELEMETRY`, `DO_NOT_TRACK`, `CLAUDE_CODE_DISABLE_NONESSENTIAL_TRAFFIC`**: With one of these set, requests to Anthropic's API began dropping analytics-only details, tool run times among them.

**`GIT_SSL_NO_VERIFY`**: On a self-hosted runner that uses Anthropic-managed git, this variable isn't passed on to the `checkout` and `post-session` hooks. The notes marked the change as breaking and dated it back to version 2.1.283, so runners updated since then already behave this way.

**`GIT_SSL_CAINFO`**: This is the variable to set for the Anthropic-managed git address on such a runner, now that those two hooks don't receive `GIT_SSL_NO_VERIFY`.